A founder set up several agents to run automatically each morning, stopped looking at them, and now sees spending rise while results get shakier. Shahboz Ibragimov, who runs a sales agent fleet on Claude Managed Agents at Anthropic Japan, explained the cause in an October 16, 2026 post: scheduled agents run every day whether he is watching or not, so waste can add up in both cost and reliability. He named three of the most common mistakes, which give the founder things to check. One is adding to existing instructions rather than updating them. Another is giving agents more context than they need for their tasks. The third is running every job on the biggest model at the highest effort level, meaning how long the model thinks before it answers.